A machine learning engineer compares two versions of a contract-drafting feature, one on the Messages API and one on Claude Managed Agents. In the traces for the first he can read what the model thought before answering. In the traces for the second he finds nothing similar and assumes his collector is misconfigured.

The difference comes from the products themselves. In the OpenTelemetry message attributes of Claude API and Anthropic SDK spans, a `thinking` content block becomes a GenAI conventions part named `reasoning`. The block's signature is not carried into that part, so he shouldn't look for it there. Managed Agents spans have no `reasoning` part, because the `agent.thinking` event doesn't include the thinking content. His comparison of reasoning text can draw only on the Messages API spans.